**A proof for the wrong position, or none at all**

Asking for the inclusion proof at one `leaf_index` and receiving a proof for another means the Access Transparency transparency log (beta) has not demonstrated the event's membership. The same holds when the API refuses the proof with `400`, `401`, or `403` for an event taken from the Activity Feed. A third case applies to checking a file of held events: the index was already under the latest checkpoint at the start, and the wait expires with no proof served. `axt-verify` classifies all three, the last in `events FILE` only, as verification failures with exit status `1`.